A research team lead is onboarding two new hires and wants a short list of habits for comparing a company with its peers. The comps-analysis skill in Anthropic's financial-services repository, written to teach Claude comparable company analysis ("comps"), sums the work up in seven key principles:

1. **Structure drives insight**: the right headers force the right thinking.
2. **Less is more**: 5-10 metrics that matter beat 20 that don't.
3. **Choose metrics for your question**: valuation analysis differs from efficiency analysis.
4. **Statistics show patterns**: median and quartiles reveal more than the average.
5. **Transparency beats complexity**: use simple formulas everyone understands.
6. **Comparability is king**: excluding a company is better than forcing a bad comp.
7. **Document your choices**: explain which metrics and why in a notes section.

Each principle pairs a rule with its reason or method, so the lead can hand over the list as it stands.